**When the MDM profile's value has no effect**

An admin sets the **Claude** tab to `off` in the MDM profile, yet Claude Desktop on third-party platforms (3P) doesn't honor it. If the deployment uses a bootstrap server, this is expected: after the app receives a bootstrap response, it disregards the MDM profile's value for this setting, whether or not the response contains one. The fix is to put the Unified Claude control key, `desktopHome`, in the bootstrap response itself.